The week after rolling out a Claude Code update, an IT administrator sees requests, tokens, and costs all step upward on the telemetry dashboard. Team leads insist that nobody changed how they work.

If the update crossed v2.1.349, the logging itself may explain the jump. From that version, Claude Code logs requests that earlier versions sent but didn't record, so OpenTelemetry dashboards can show higher request counts, token totals, and costs after the upgrade.

The newly logged `api_request` events fall into two groups. One is cancelled or failed responses, which are marked with a `request_status` attribute. The other is background requests, such as model validation, quota checks, and API key checks. To see how much of the step comes from these additions, the administrator can count the events that have `request_status` and look at the background requests separately before concluding that usage grew.